Client metadata in `openid-client` v5 holds the setting that decides which ID token algorithm the library accepts. For Sign in with Claude, which is in beta, set `id_token_signed_response_alg` to `ES256` in that metadata. With this value the client accepts the ES256 signatures that Anthropic puts on an app's ID tokens by default. The setting has no influence on the algorithm Anthropic signs with, which changes only in the Claude Console.